# How to unpause an agent on a self-hosted Claude Managed Agents server

A paused agent on a self-hosted Claude Managed Agents server refuses new work until someone unpauses it. The SDK and the `ant` CLI have no method for pausing an agent, so this guide uses an HTTP request with the `managed-agents-2026-04-01` beta header.

**1. Confirm the status.** Retrieve the agent and wait until `status.type` reads `paused`, not `pausing`. If you act early, a worker can run an open tool call without any message from your client, or the agent can reply to an earlier message. Even at `paused`, custom tool calls and calls waiting for approval can remain open.

**2. Check who can lift the pause.** When risk detection paused the agent automatically, only an administrator can lift it, and the next check can pause the agent again. In the server's console, the action is labeled **Resume**.

**3. Send the request to your own server.**

```bash
curl "$ANTHROPIC_BASE_URL/v1/agents/agent_local_011CYm1BLqPXpQRk5khsSXrs/unpause" \
  -sS \
  --fail-with-body \
  -X POST \
  -H "x-api-key: $ANTHROPIC_API_KEY" \
  -H "anthropic-version: 2026-10-21" \
  -H "anthropic-beta: managed-agents-2026-04-01"
```

Here `x-api-key` holds the server API key. With a single sign-on token, send `Authorization: Bearer $ANTHROPIC_AUTH_TOKEN` in its place. Any request that you adapt from other Claude documentation must also go to `$ANTHROPIC_BASE_URL`. Sending it to `https://api.anthropic.com` hands your token or your server's key to Anthropic.

**4. Read the response.** The server returns the agent, now with `status.type` set to `active`.

**5. Expect most sessions to wait.** Each of the agent's own sessions waits for a message or for the answer to an open call, unless one of its workflow runs ends. A coordinator, meaning an agent that lists this one as a subagent, behaves differently: its session can run this agent's work immediately.